`handle(event)` is the first statement in the TypeScript stream loop for Claude Managed Agents; it stands for the application's own event handler and runs before any exit check.

```ts
for await (const event of stream) {
  handle(event)
  if (event.type === 'session.status_terminated') break
  if (event.type === 'session.status_idle') {
    if (event.stop_reason.type === 'requires_action') continue
    break
  }
}
```

A terminated session ends the loop. An idle one continues only for `requires_action`, and the last `break` covers `end_turn`, `retries_exhausted` and `budget_reached`. On self-hosted sandboxes, do not `continue` forever when nothing is pending, because that signals a failed worker.